With a job finished and a client waiting, a freelance wedding photographer needed to bill a couple that afternoon. She had seen that her accounting connection in Claude was marked for retirement and wondered whether it could still do the job today.

It can. According to its Claude marketplace listing, the "[Retiring] Intuit QuickBooks" connector keeps working until it retires. In that time, users can still send invoices, estimates and payment links. They can also get reports, bills, customers, payroll and loan details.

She could therefore send the couple an invoice or a payment link through it. The window is limited: the connector leaves the directory on Dec 22, 2026 and stops working in January 2027, after which keeping QuickBooks in Claude requires connecting Intuit QuickBooks, or Intuit Accountant Suite [Beta] for accountants.